The target state is a pull request that is green and waiting on nothing but a code owner's approval. For PRs that Claude itself opened, a team can reach that state by writing a custom slash command: it has Claude collect the failing checks and the review comments still unresolved, deal with them, and push fixes until the PR gets there. The AI-native SDLC playbook calls this letting Claude babysit the PR to merge.